A recipe app lets its operators pick any Claude model from a dropdown to tag dishes by cuisine. The developer keeps a hand-written table of which models can answer without reasoning first, and the table keeps going stale. Some picks now fail with a 400 error.

The Models API holds this information. Turning off thinking means setting `thinking.type` in a Messages API request so that Claude answers with no reasoning up front. A model accepts `"disabled"`, `"between_tools"` or neither. Before sending a request, retrieve the chosen model and read `capabilities.thinking.types`. Each of the two values has a `supported` flag there. A request that uses a value whose `supported` is `false` gets a 400 error, so send only a value marked as supported. If neither is, leave both out and lower effort for speed instead.